**If I want to know which products get sent back most often, that falls under the analytics part of the Redo plugin for Claude, correct? And does it go beyond one-off questions?**

Correct on the first point: top returned products is one of the examples that the Redo plugin's Claude marketplace listing gives for its redo-analytics skill. That skill is for when a Redo merchant asks for numbers about their store. The listing's other examples are return rates, refunds, exchanges, trends over time and a custom report. It also goes beyond single questions, because the description of redo-analytics says to use it when the merchant wants to save, schedule or export.